To put a repository's skills in front of an agent, create a session that mounts the repository. In Claude Managed Agents (beta) with the Python SDK, you pass the ID of an existing agent, the ID of an existing environment, and a resource giving the repository URL, a mount path and a GitHub token. Self-hosted sandboxes don't support this resource, and the platform won't review the skills it finds in `.claude/skills`, so mount trusted code only. The call is `client.beta.sessions.create` with a `github_repository` resource:

```python
repo = {
    "type": "github_repository",
    "url": "https://github.com/org/repo",
    "mount_path": "/workspace/repo",
    "authorization_token": "ghp_your_github_token",
}

session = client.beta.sessions.create(
    agent=agent.id,
    environment_id=environment.id,
    resources=[repo],
)
```